**Endpoint requirements for Claude API span delivery**

An internal host won't work as a target for Claude API spans: the API delivers solely to public HTTPS hosts so that a destination can't point at internal infrastructure. A valid address is a base URL on port 443 with a hostname (not an IP), which doesn't redirect and leaves off `/v1/traces`. That value goes in the OTLP endpoint URL field of a telemetry destination. An organization admin creates one in the Console by opening Settings > Telemetry destinations, choosing Add destination, and selecting a provider or Custom. API tracing is in beta.